Five alerts often turn out to be a single incident, which is why Claude's job at the detection stage of Anthropic's On-Call Kit is to watch alert channels, triage whatever fires and correlate across channels. Detection itself remains with the alerting the team already has, and anything page-worthy goes straight to a human. When a service is new and has no alerts, the kit has Claude write conservative starter rules, which a person installs ahead of launch.